**`--proxy-authorization-command` and `--proxy-authorization-file`**

These two flags tell the Claude Code self-hosted runner where to read the value of a `Proxy-Authorization` header. They serve corporate egress proxies that demand the header on every connection, where the token often rotates too quickly to be written into the proxy URL. You still set `HTTPS_PROXY` or `HTTP_PROXY` to the proxy's URL in the usual way and then add one of the flags.

```
--proxy-authorization-command <command>
--proxy-authorization-file <path>
```

Claude Code v2.1.238 or later is required for both, and each has an environment variable form. Self-hosted environments are in public beta on Team and Enterprise plans.